**Q: I need to bump our Claude for M365 manifest version, and maybe issue a fresh add-in ID to get past an Admin Center cache. Any risk to users' saved chats and skills?**

Neither change touches them. Raising the manifest version keeps the stored data intact, and so does issuing a new ID to clear an Admin Center cache. Office opens the manifest's `<SourceLocation>` URL in an embedded browser, and that browser finds storage by scheme, host, and port. The version and the ID are never part of the lookup.

Leave the address alone while you edit the manifest. Serving the add-in from a different host or port, or over `http`, would give users a new, empty store.